**The new Claude model is way chattier than the one I was used to, and the tone feels different too. Am I stuck with it?**

No. When a new Claude model is more talkative or less talkative than you'd prefer, or takes a different tone, you can shape its behavior at three levels: within a single conversation, within a project, or across your entire account. The tools are Claude's personalization strategies: enabling memory, allowing Claude to search past chats, and using projects, which can hold custom instructions and custom context. Anthropic suggests thinking of these as giving feedback to the new model. You might ask for shorter replies in one conversation, or put that preference in a project's custom instructions.